Sofia prototyped a hiking-route advisor in Python, and her company's Java team will now build the production version on Anthropic's hosted infrastructure. They need the equivalent of the line that opens a conversation whenever a hiker taps "plan my trip".

Her prototype used the Claude Agent SDK's `async with ClaudeSDKClient(...)`; `query(...)` plays the same role. Claude Managed Agents (beta) replaces both with a session, a server-side conversation that the client creates and then drives by sending and receiving events. The Java team calls `client.beta().sessions().create(...)`, the same spelling Rust uses. The other clients use these forms:

- Python: `client.beta.sessions.create(...)`
- C#: `client.Beta.Sessions.Create(...)`
- Go: `client.Beta.Sessions.New(...)`
- PHP: `$client->beta->sessions->create(...)`
- CLI: `ant beta:sessions create`
- curl: `POST /v1/sessions`

Once the session exists, the hiker's request is sent as a `user.message` event, and replies arrive as `agent.message` events. Some steps differ on Amazon Bedrock.